**Q: My teammate's review comment says our Claude Managed Agents agent "forgot to enable thinking" and that we should copy the `thinking` object over from our Messages API code. Is she right?**

There's nothing to copy, because an agent in Claude Managed Agents has no `thinking` field. On the Messages API, that request field sets whether Claude thinks in thinking blocks, and you pick a `type` such as `"adaptive"`. Managed Agents takes that decision out of your hands and sets the thinking configuration itself.

Your agent hasn't missed a step. The platform applies adaptive thinking, where Claude determines whether and how much to think. Claude 4.5 models are the exception: they run with extended thinking, which works against a token budget, and Managed Agents fixes that budget so that you can't change it.